**How to use Claude for Legal's product-legal plugin**

The product-legal plugin belongs to Anthropic's Claude for Legal repository. What it returns is a draft that an attorney reviews, verifies and takes responsibility for.

**Run the cold-start interview.** Commands follow the pattern `/<plugin>:<command>`. The interview in product-legal connects the launch tracker and learns calibration. The ip-legal, litigation-legal and privacy-legal plugins each have a `cold-start-interview` of their own for learning their practice.

```
/product-legal:cold-start-interview
```

**Match the command to the job.** A quick question goes to the first command below, which gives a fast "is this a problem?" answer. The second runs a full launch review against framework and calibration. The third reviews marketing copy for claims that need work.

```
/product-legal:is-this-a-problem
/product-legal:launch-review
/product-legal:marketing-claims-review
```

**Know the two pieces without slash commands.** feature-risk-assessment is a skill that deep-dives the risk of a single feature when launch review flags it. launch-watcher is a scheduled agent that monitors the launch tracker for upcoming reviews.

**Organize matters.** `/product-legal:matter-workspace` manages matter workspaces at the practice level. The same `matter-workspace` command name appears in ip-legal, litigation-legal and privacy-legal, so only the prefix changes, as in `/privacy-legal:matter-workspace`.